`tags` on a Claude Compliance API local session is a map from each tag key's text to its value's text. It holds the tags that the session's latest retained inference call was sent with, so a tag change shows only after the session's next call. The map is empty when that latest call had no tags, such as a call made in a project, or when the organization's tags aren't served.